**Organization-wide and per-team restrictions for Claude Code**

Some Claude Code restrictions should bind all developers, while others vary between teams. In the Enterprise Admin Console, the per-team ones go in a group's policy. The ones meant for everyone, for example `deniedModels`, `deniedMcpServers`, `permissions.ask`, `permissions.deny`, or `sandbox.filesystem.denyRead`, are copied from the old managed settings into one shared place, along with hooks and `statusLine`. Those last two run commands on developers' computers with no prompt beforehand. The shared place is the JSON on the console's **Claude Code** page.